**Joining one person's usage by identity provider subject**

To combine a single user's activity in the terminal, Claude Desktop and Cowork, join telemetry on the identity provider's `sub` claim, which sessions signed in through the Claude apps gateway report under two names. Comparing `user.id` across all three surfaces does not work, because Desktop and Cowork fill that attribute with an anonymous identifier. The correct pairing takes `user.id` from terminal Claude Code exports and matches it with `enduser.sub` from Desktop and Cowork exports, an attribute that needs Claude Code v2.1.274 or later on the gateway server.